A product with inventory tracking turned off looked like something nobody buys, yet it was the best-selling coffee in the catalogue. A P&L summary showed zero expenses and 100% gross margin above USD 984,591 of expense rows. "One payroll due" hid four periods where nobody got paid, a top-10 aging report dropped the only 91-day debt, and `available: 0` at a payment processor concealed funds landing in two days. These are five of nine cases of one mistake, across nine different connectors, listed in the "Absent is not zero" file of Anthropic's Small Business plugin.